**Separating teams' self-hosted workers on Google Cloud**

Two teams that run self-hosted Claude Managed Agents (beta) workers on Claude Models on Google Cloud (Anthropic managed) are not kept apart by having different workspaces in a shared project. Separate access takes one Google Cloud project per team, each with its own Anthropic organization. The reason is the reach of the role a worker holds on the project, such as `roles/claude.user`, which extends to all of that project's workspaces.